**Q: My draft came back with dozens of margin comments from colleagues, and the other side sent their markup too. Is any of this something Claude can take on in Word?**

Both jobs fit Claude for Word, the Microsoft Word add-in offered on Pro, Max, Team, and Enterprise plans.

For the comments, Claude can work through the threads. It edits the anchored text, meaning the passage a comment is attached to, and then replies in the thread with what it changed.

For the other side's markup, Claude can summarize counterparty redlines, which are the revisions the other party made to the document. It also flags the revisions that are worth pushing back on.